**Matching exercise: statement IDs in an EFS customer-held bucket stack**

Each IAM statement in the Enterprise Frontier Safeguards (EFS) CloudFormation template for a customer-held Amazon S3 bucket has an ID (`Sid`). Match each ID to a description.

IDs: (1) `ProbeUnderVerifyPrefix`, (2) `NobodyHardDeletesSlabVersions`, (3) `ReadRetentionPrefixes`, (4) `ReadWriteSoftDeleteRetentionPrefixes`, (5) `ListRetentionPrefixes`.

- A. Gets objects and their versions in `slab-manifest/`, with no write action.
- B. Lives in the bucket policy and outlasts the stack.
- C. Handles test objects.
- D. Appears in two roles with different actions.
- E. Writes and soft-deletes in `slab-manifest/`.

**Answers**

**1–C.** The `anthropic-efs-${RoleDigest}-verify` role serves "Test setup" and later checks. This statement permits `s3:PutObject`, `s3:GetObject`, `s3:GetObjectVersion`, `s3:DeleteObject` and `s3:DeleteObjectVersion`, solely under `verify/*` and `safeguards-data/verify/*`. A separate statement lets the role read the bucket configuration.

**2–B.** As long as it remains, every principal's request to permanently delete a version under `slab/` or `safeguards-data/slab/` fails, though lifecycle rules keep removing versions. Deleting the stack retains the policy, so the statement has to be taken out before the bucket can be emptied.

**3–A and 4–E.** These belong to the read and maintenance roles. Among ingest, read, maintenance, media-erasure and verify, no other role can enter `slab-manifest/` or `safeguards-data/slab-manifest/`.

**5–D.** In the read role it allows `s3:ListBucket` and `s3:ListBucketVersions` for `slab/*`, `media/*` and `slab-manifest/*`. In the maintenance role it allows `s3:ListBucket` only, for those prefixes plus `inventory/*`. Both rely on an `s3:prefix` condition that repeats each prefix under `safeguards-data/`.